Service-account auth to Agent Platform (the service previously named Vertex AI), Secret Manager, Cloud SQL for PostgreSQL, and a choice between Cloud Run and GKE make up the stack for one example of hosting Claude Gateway. Agent Platform serves as the gateway's upstream in that arrangement. This combination is the Claude Gateway on Google Cloud reference deployment, published in the anthropics/claude-code GitHub repository under `examples/gateway/gcp` as a working example to be adapted rather than a supported production deployment.